Upgrading the cluster becomes your job when Claude Managed Agents (beta) sandboxes run on GKE through the `cma-sandboxes` Helm chart. Accepted versions are 1.35, and 1.36 from 1.36.3-gke.1767000 onward. Because sandboxes can fail once GKE automatically moves to the next minor version, those upgrades must be blocked. The block holds no longer than the support period of your minor version, and you need to upgrade before it ends. The GKE mechanism that provides the block is a maintenance exclusion.